**How much faster did the "State of Electronic Music" report get made once Audience Strategies brought in Claude?**

According to Anthropic's case study on Audience Strategies, the overall timeline for creating the report dropped from 3 months to 4 weeks. The writing phase alone, which used to take 4 weeks, was shortened to just a few days. The "State of Electronic Music" report is the annual study of the UK's £2.4 billion electronic music sector that Audience Strategies produces in partnership with the Night Time Industries Association (NTIA), and the company uses Claude through Claude Enterprise.